Amateur radio operators ask a club's chat bot how long to cut a wire antenna. The chat room prints messages exactly as sent, so a simple division shows up as `\frac{}{}` markup that members struggle to read.

Claude's latest models default to LaTeX, a math markup notation, for equations and technical explanations. A short instruction switches them to plain-text math by naming the notations to avoid and the characters to use. Here it is as a system prompt for Claude Opus 5.6 in the Python SDK, written as a raw string so the backslashes survive:

```python
client = anthropic.Anthropic()

message = client.messages.create(
    model="claude-opus-5-6",
    max_tokens=1024,
    system=r"""Format your response in plain text only. Do not use LaTeX, MathJax, or any markup
notation such as \( \), $, or \frac{}{}. Write all math expressions using standard text
characters (e.g., "/" for division, "*" for multiplication, and "^" for exponents).""",
    messages=[
        {"role": "user", "content": "How do I work out the length of a dipole antenna?"}
    ],
)

print(message.content)
```

The bot is now asked for expressions such as `a / b` and `x^2`.